Release manager Oona works in a repository where a broad deny rule blocks every `git push` in Claude Code. Her session also has an ask rule for one exact command, `git push origin release`, and she expects a prompt that she can approve. Claude Code refuses the command without asking.

That is the behavior since Claude Code 2.1.319 (November 6, 2026). The release changed a session's exact Bash or PowerShell ask rule so that the command is refused, not asked about, when a broader deny rule covers it. A narrower ask rule in the session therefore doesn't produce a prompt for a denied command.

As long as the broad deny rule covers that push, Oona can't approve it through the exact ask rule. A colleague on Windows using PowerShell commands meets the same result.